**I copied the example `ant-apply.yml` workflow for GitHub Actions. That's my whole CI setup for Claude agents done, right?**

You have half of it. The recommended setup for the `ant` CLI's `ant apply`, which syncs Claude API resources such as agents and environments with your files, runs at two moments:

```bash
# on pull requests, so reviewers can read the plan
ant apply --dry-run .

# on the default branch, after the merge
ant apply --yes .
```

The example workflow, `.github/workflows/ant-apply.yml`, triggers on every push to `main` and performs the second command only. It contains no pull request plan, so you need to add that run yourself. Treat its output as reading material for reviewers, since a dry run exits 0 even when the plan is blocked.